Students using a homework-help app keep refreshing the page because the tutor, built on Claude Fable 5.2, goes quiet while it looks through course materials. It often launches its first lookup without a word about its plan. The developer is ready to rewrite the system prompt.

Some of this is model behavior. Claude Fable 5.2 sometimes produces little user-facing text across long runs of tool calls, and its first tool call may come with no statement of what it is about to do. Frequent updates matter most in interactive products like this tutor.

Before touching the prompt, the developer should check whether the app receives the updates the model already writes. On Claude Fable 5.2 these arrive between tool calls as progress-update `thinking` blocks, and their text is empty while `thinking.display` stays at its default of `"omitted"`.